**`bucket_width` on the per-user token usage report**

`bucket_width` sets the time granularity of `GET /v1/organizations/analytics/user_usage_report`, the legacy Claude API per-user token report for Claude Enterprise organizations. Its accepted values are `1d`, `1h` and `1m`. With it set, a user gets one row for each time bucket that contains usage, and every row has `starting_at` and `ending_at` populated. Setting it makes the `ending_at` query parameter required. At `bucket_width="1m"`, the range is capped at 24 hours.

```
GET /v1/organizations/analytics/user_usage_report?starting_at=2026-03-01T00:00:00Z&ending_at=2026-03-08T00:00:00Z&bucket_width=1d
```